An operations analyst finds that a family's account balances do not seem to add up to the figure at the top of a portfolio report, and he needs to know where the numbers came from. In a drift analysis from the portfolio-rebalance-review skill of Anthropic's Claude for Financial Advisors plugin, the Data Note answers him.

The Data Note records the systems read and the as-of date each one states. It gives the household total and says whether every account and asset-class subtotal ties to it, or which do not and by how much. It states whether the view is with or without fund lookthrough (seeing into a fund's holdings) and what that changes. Where they apply, it adds the saved portfolio the analytics read, any position proxied or excluded at the advisor's direction with its value, and any earlier figure superseded and why.